**CVP security requirements and cloud credentials**

The Cyber Verification Program (CVP) has security requirements that affect how people reach Claude through a cloud provider. They don't permit long-lived cloud credentials, and each approved user must sign in as themselves. For Defense Access, the program's article sets out separately when the credential rule applies. Admins should read these requirements before deciding how users will authenticate to the cloud provider.